Midway through a conversation with Claude about the new price tiers, a sales director named Marcus realizes that a moving comparison would land better at the kickoff than a static table. He assumes he has to leave the conversation and open some other tool.

He can stay where he is. Claude Motion, which turns content into short animations and is in beta on Team and Enterprise plans, can be started from any chat. There are two ways to do it there:

- Ask in plain words, for example, "Animate how our pricing plans compare, for the sales kickoff," or "Turn this quarterly report into a 30-second explainer for our all-hands."
- Select "Output" in the message box and choose "Motion."

If Marcus's organization is on Enterprise, an owner must have turned the feature on first, because it is off by default on that plan.